**Handling PDF and .txt citations in the same loop**

*Users give my reader app either PDFs or plain text. I'd guessed both come back with page numbers. Can one branch cover them?*

They need two branches, because the Claude API C# SDK uses a different type for each. In a `switch (citation.Value)`, `CitationCharLocation` handles plain text documents and locates the quote with `StartCharIndex` and `EndCharIndex`. `CitationPageLocation` handles PDFs and uses `StartPageNumber` and `EndPageNumber`. Both expose the quoted passage as `CitedText`.

```csharp
switch (citation.Value)
{
    case CitationCharLocation c:
        Console.WriteLine($"{c.CitedText} (chars {c.StartCharIndex}-{c.EndCharIndex})");
        break;
    case CitationPageLocation p:
        Console.WriteLine($"{p.CitedText} (pages {p.StartPageNumber}-{p.EndPageNumber})");
        break;
}
```

`citation` is one entry of a response block's `TextBlock.Citations`, which may be null.